**When the permission check in Claude Managed Agents refuses a custom tool call, how does the agent find out? I'm wondering whether my app has to report it somehow.**

The agent receives a tool result saying the call was denied. Your application's part is to do nothing with the call: if `evaluated_permission` is `deny`, skip it and don't execute the tool.

The skip has to be in your code, because custom tools in Claude Managed Agents (beta) run in your application, and an application that ignores the field can run denied calls. You also can't reverse the outcome. If the server denied the call under the `auto` policy, where it determines whether to allow, deny or ask, a `user.tool_confirmation` for that event is rejected with a 400 error.